**An empty thinking block although summaries were requested**

Suppose a Claude API request to Claude Sonnet 5.6 or Claude Opus 5.6 asks for thinking summaries and a thinking block still arrives blank. The reasoning may have been interrupted by a refusal, or the response may have reached its output limit. It's also possible that nothing went wrong, because these two models can leave a block empty in a response that finishes normally, even when `display` in `thinking` is `"summarized"`. To tell the interrupted cases from a normal ending, read the stop reason, returned as `stop_reason`.